Beckett, the Claude marketplace plugin for self-organizing notes, tasks, calendar, grocery lists and similar personal information, is set up from its Connectors tab. A user begins by selecting Connect on that tab. The next step is to sign in, or to create an account, as the plugin's listing instructs.